**Finding out which remote machine a Claude Desktop SSH session used**

Tracing exported Claude Code telemetry back to the remote machine behind a Claude Desktop SSH session depends on where the machine name has to appear. If metric datapoints must include it, give each machine a name as a custom attribute in `OTEL_RESOURCE_ATTRIBUTES`. If having `host.name` in the OpenTelemetry resource block is enough, and that is the only place this option sends it, set `OTEL_RESOURCE_INCLUDE_HOST=1`.